Section 9.4.4 of the FDA clinical protocol template, kept with the clinical-trial-protocol skill in Anthropic's anthropics/healthcare repository, asks how adverse events (AEs) will be coded, calculated and presented. Its example for coding is the Medical Dictionary for Regulatory Activities (MedDRA), and for calculation it is counting each AE once only for a given participant. For presentation, it suggests severity, frequency and relationship to study intervention by System Organ Class (SOC) and preferred term groupings. The protocol should also say what will be reported about each AE, such as start date, stop date, severity, relationship, expectedness, outcome and duration.